**Choosing how deep a Claude Security scan goes**

For a quick first look at your code, the Claude Security plugin in Claude Code has a level that skips the architecture map when scanning a codebase: `low`. For more hunting in the same code on top of the default work, there is `high`. If you pick nothing, the scan runs at `medium`. Whichever of the three you use, findings pass through identical independent verification. The setting that these values belong to is called scan effort.